**Which identifier goes in the token's scope?**

A telecom's network diagnostics agent runs on a self-hosted Claude Managed Agents server. The model gateway in front of it validates Microsoft Entra ID tokens against its own app registration. An engineer has several Azure identifiers on hand and is tempted to reuse one from another internal service.

The `azure` credential supplier fits this gateway. Replace the `credentials` block in the server's settings file:

```yaml
inference:
  credentials:
    supplier: azure
    azure: { scope: "api://11111111-2222-3333-4444-555555555555/.default" }
```

Build `scope` from the application ID URI or the application ID of the gateway's app registration, and append `/.default`. Name the gateway's own registration and nothing else. The server hands this token to the gateway, so a token for another resource would let whoever runs the gateway act as the server at that resource. Restart the servers once the setting is in place.